**The Claude Code skill bundled in `@quickdesign/cli`**

The `@quickdesign/cli` npm package bundles a complete Claude Code skill: a `SKILL.md` file plus per-domain reference docs covering image, video, Spy Brands, Brand DNA and UGC pipelines. The recommended install is `quickdesign init`, which copies the bundle into `~/.claude/skills/quickdesign/`. Claude Code picks it up on the next session. For manual inspection or copying, the bundled files are at:

```
$(npm root -g)/@quickdesign/cli/skills/quickdesign/
```